The AppScreens plugin does more than produce App Store and Google Play screenshots, according to its Claude marketplace listing. The listing says it also includes four kinds of supporting work: inspiration, screenshot audits, A/B test planning and release preparation. Four of its skills carry matching names: `screenshot-inspiration`, `screenshot-audit`, `screenshot-ab-test` and `app-release-prep`.